**Q: Which error goes in the termination when an MCP event type is deleted versus when its schema breaks?**

The MCP Events extension (SEP-3415, Final, created 2026-10-05) uses two different errors. When the event type was removed, the `error` is `NotFound` with this `data`:

```json
{"kind": "event"}
```

When the type still exists but its schema was changed incompatibly in place, the `error` is `Unsupported`, and `data` names the schema that changed:

```json
{"feature": "payloadSchema", "reason": "schema_changed"}
```

Here `feature` is either `"payloadSchema"` (the shape of delivered event data) or `"inputSchema"` (the subscription arguments). The error accompanies `notifications/events/terminated` on push streams and the `terminated` envelope sent to webhook subscriptions. Purely additive schema changes must not trigger either termination.